Samir has just moved from a personal account to a new one for his job. When he next uses Claude Code, it prints `Sign in again to take your previous account or API key off the config file.` A teammate setting up a fresh machine sees `Couldn't save your login`. Both wonder whether the service is down.

Neither message is listed as a server error. The Claude Code error reference classes these three as authentication errors:

- `Not logged in · Please run /login`
- `Couldn't save your login`
- `Sign in again to take your previous account or API key off the config file.`

Samir and his teammate open the Authentication part of code.claude.com/docs/en/errors for the meaning and fix of each. Two of the messages state their next step directly: run `/login`, or sign in again.